**Comparison: an agent fleet prototyped in Claude and deployed on Claude Managed Agents**

Shahboz Ibragimov of Anthropic's Japan team built his sales agents twice. He prototyped the whole fleet in Claude and later moved it to Claude Managed Agents (beta), Anthropic's managed agent infrastructure on the Claude Platform. His October 2026 account maps each piece of the prototype to a counterpart.

| Purpose | Prototype in Claude | On Claude Managed Agents |
|---|---|---|
| Instructions for one job | A skill per agent | The agent's system prompt |
| Running without a manual start | A scheduled task for each skill | A schedule on the agent's deployment |
| Knowledge base | A shared folder on his laptop that every skill wrote its learnings into | A memory store |
| Changes to instructions | Requested in whatever chat was open | Each change saved as a new version, giving the agent a numbered history |

The last row explains the move. With one skill being edited from many conversations, his setup had grown hard to follow, and he wanted each agent defined once, in one place, with every change visible. Passing the prototype to teammates was awkward too: they received a zip file of skills and Markdown files, uploaded it to Claude and answered a round of setup questions before it worked.

Scheduling differs in where it lives. In the prototype, each schedule was a task set up in his own app. On Managed Agents the schedule is part of the deployment, so the agents run whether his laptop is open, closed or offline. He sets cadence and timezone in the Console beside the deployed agent's instructions and tools and maintains no cron jobs.

Ibragimov's advice is to begin in Claude and move agents to Managed Agents once there are more than one can comfortably keep track of.